**Q: If I add company-wide instructions to Claude Desktop on 3P, won't they replace Claude Code's system prompt and wipe out our repos' CLAUDE.md files?**

They replace nothing. The text you put in the `organizationInstructions` key is appended to a Code session's system prompt, after Claude Code's own prompt, which stays in place. Instructions in `CLAUDE.md` still apply too, so your teams' project guidance keeps working alongside the organization's text. Claude Desktop on 3P treats `organizationInstructions` as an always-applied key: it is passed directly to the Claude Code process, takes effect on every Code session, and can't be overridden by a user's Claude Code settings or by a separately deployed `managed-settings.json`.